**I'm new to the Claude API. My app accepts image uploads, and I'd love for it to pick a model that handles them without me hardcoding one. Is that possible?**

It is, using the Claude Models API, which lets an application select a model by capability at runtime. That API answers questions such as what a given model's context window is, whether a model supports vision, thinking or effort, and which models support a particular feature. Your case is the last kind. Vision is reported as `image_input`, so in the Anthropic Python SDK you can collect the candidates like this:

```python
vision_models = [m for m in client.models.list()
                 if m.capabilities and m.capabilities.image_input.supported]
```

Choose one from that list and use its `id` in your requests.